The Claude Enterprise Analytics API and the admin console's CSV exports do different jobs for administrators of Claude for M365 (Claude for Excel, PowerPoint, Word, and Outlook). The API delivers per-user, per-surface, and per-organization usage aggregates to a BI or reporting pipeline. The CSV exports of Team and Enterprise plan usage, downloaded from the usage analytics dashboard, include per-seat and per-surface spend for chargeback. Both apply when users sign in with their Claude accounts directly, not through a third-party platform.